Which credential should the review job use? A developer at a crop-monitoring service on Claude Platform tried the key that powers the farmers' chat feature and got 404. He then tried a token belonging to a junior teammate and got 403.

Reading flagged messages through the Safety Cases API on Claude Platform takes an access token for flagged messages. Two conditions apply to it: the token has the `flagged_messages:read` scope, and its user or service account has the admin role. A 403 on a message read is the signal to check both, so he should confirm the scope on the teammate's token and the role on that account. The first failure has a different explanation. A Developer API key doesn't work for message reads and returns a 404 error, which is easy to mistake for a missing message.